The Rillet plugin, according to its Claude marketplace listing, supports four kinds of work once Claude is connected to a Rillet general ledger. Users can query financials, analyze revenue and SaaS (software as a service) metrics, manage AR/AP (accounts receivable and accounts payable), and create journal entries. The listing says that users do these things in plain English.